**Which leftover instructions inflate the bill?**

*If I only have time to delete a line or two from an old prompt to cut cost on Claude Opus 5, what kind of line should I hunt for?*

Look for instructions that the newer model takes too literally, because those are the ones that cost money. Anthropic's support-desk evaluation gives two examples on Claude Opus 5. Deleting "verify twice" reduced the cost per ticket, and deleting "be maximally thorough" reduced it by nearly as much.

Lines like these were usually added to compensate for an older model. Followed to the letter, they lead to extra tool rounds and extra writing that you pay for without gaining accuracy.